Running SAP HANA administration and development commands from inside a conversation with an AI assistant is the stated purpose of one Claude Code plugin. Its Claude marketplace listing claims that the assistant gets full access to those commands. The plugin achieves this by wrapping an existing open-source project named hana-cli, and it is listed under the name SAP HANA CLI.